**I spotted "pkill: refusing to run" in a Claude Code tool result, but nothing alerted me. Do I have to step in?**

Usually not. On Linux, Claude Code refuses a `pkill` or `pkill -f` command whose pattern would match the Claude Code process itself, and it reports this inside the Bash tool result. No banner is printed in your terminal. The message reads:

```text
pkill: refusing to run — this pattern matches the Claude CLI process (PID 12345). Narrow the pattern, or target your own children with `pkill -P $$ ...`.
```

The PID identifies the Claude Code process that the pattern matched. Claude receives the text as the tool's result and usually adjusts the command unprompted. This refusal applies from v2.1.214; before that version the command ran and a matching pattern killed the session mid-turn.